`skillScanningAllowedFingerprints` holds the fingerprints of skills and plugins that the security scan blocked and that an administrator chooses to allow. Claude Desktop v20.24353.0 (2027-01-05) added it for third-party (3P) deployments. Users get the fingerprint by copying it from the blocked item. The administrator should read the files of the skill or plugin before adding its fingerprint to the setting.